**Reaching a maintainer after filing a private MCP security advisory**

A reporter who has already filed a private security advisory against a Model Context Protocol (MCP) repository may still have trouble getting to the correct maintainer. The known contact for that situation is the MCP Security Interest Group, which calls the work vulnerability disclosure routing. Security defaults across SDKs and the coordinated handling of SDK advisories are topics that the same group shares with the SDK maintainers.